**Q: Total newcomer here. What actually happens during a Claude browser agent session, say one that compares information in two tabs and then completes a form?**

With the browser use tool (`browser_toolset_20260801`) on the Claude API, the work is split between Claude and your code. Your application drives a browser that it controls and returns screenshots or page state. Claude calls page-aware member tools such as `read_page`, `find`, `form_input` and `get_page_text`, and combines them with clicks and typing. Because of those member tools, it can act on element references in addition to pixel coordinates. Your example matches what the tool is meant for: filling forms, reading page content and working across tabs.